# Worked example: scheduling an inference credential rotation for Claude Desktop

An administrator runs a bootstrap server, the HTTPS endpoint named in the Claude Desktop key `bootstrapUrl` (available since version 1.10628.0). It returns a per-user JSON config overlay whose values override local settings and are read-only to the user. One of those values is the inference credential, and the administrator publishes a new one on Monday at 09:00. The question is when the old one can be revoked.

A changed inference credential applies only after the app restarts, so the previous credential must stay valid until the fleet has relaunched.

**Running devices, base calculation.** Add one re-check interval to the relaunch window:

| Setting | Meaning | Default |
| - | - | - |
| `configRecheckIntervalMinutes` | How often a running app checks for a new response | 10 minutes |
| `relaunchEnforcementHours` | How long the user may keep working before a restart is enforced | 24 hours |

The defaults sum to about a day, which makes Tuesday morning the minimum.

**Running devices on Claude Desktop 20.12914.0 or later.** The automatic relaunch can also wait for unfinished work, such as an upload or unsaved work in an artifact, for up to six hours. On a Mac it can wait up to six more hours for a locked keychain. Time spent asleep doesn't count toward these waits. For these versions, keep the previous credential valid for about three days, which moves revocation to Thursday.

**Devices that are off.** A laptop that is shut down for the week follows neither figure. The previous credential should remain valid until that device's next launch, so the administrator holds revocation until those machines have started Claude Desktop again.